A director of engineering at an online retailer wants to hear from someone who has run a large commerce platform through its busiest weekend, and she has half an hour to spare in early December. A webinar listed on claude.com fits that slot. It is titled "Engineers, agents, and Black Friday: what Shopify learned at peak" and is scheduled for December 3, 2026, from 11:20 to 11:50 AM PT.

The featured speaker is Farhan Thawar, Shopify's VP and Head of Engineering. According to the listing, he shares what the Black Friday weekend showed about three things at Shopify: its systems, its people and its agents. Those three subjects match the director's questions about infrastructure, staffing and AI agents, so she blocks 11:20 to 11:50 AM Pacific on December 3, 2026.